**What a thread fork starts from**

`thread.fork()` (Python form) on the SDK message thread helper always begins with the whole conversation. It cannot branch from an earlier response. When later turns should be discarded, use the helper's params instead: they hold its fields and full conversation, so shorten `messages` and pass the params to the method that creates a helper. Message threads are a Claude API beta (`message-threads-2026-08-12`) that stores a conversation on the server for a short time.